Worried about paying repeatedly for old reasoning, the maintainer of a knitting pattern assistant on Claude Haiku 4.5 has opened a ticket to scrub it from the history before every request.

The ticket can be closed. Claude Haiku 4.5 is a model on which the Claude API strips previous thinking blocks, the reasoning generated during each turn's output phase. If the app passes them back, the API removes them automatically. Thinking is billed once as output tokens when generated and is not carried forward as input to later turns, which preserves token capacity for conversation content.

This applies to all Haiku models through Claude Haiku 4.5, Opus models before Claude Opus 4.5 and Sonnet models before Claude Sonnet 4.6. A move to Claude Haiku 5.5 would change it, since that model keeps previous thinking blocks by default and they are billed as input tokens.